Port 8400 on `127.0.0.1` is where your client finds the old server while you correct records after a Kubernetes restore of self-hosted Claude Managed Agents. The connection comes from a command that has to keep running, so the client gets a second terminal, which you use from then on. With `$server` set to the server's Deployment name, the first terminal runs `kubectl port-forward`:

```bash
kubectl -n cma-server port-forward --address 127.0.0.1 svc/$server 8400:8400
```